**Q: What two things does a Claude Managed Agents session need before it can launch, and what is a session anyway?**

It needs an agent and an environment configuration, and you launch it by referencing both. The agent defines the model, system prompt, tools, MCP servers and skills. The environment sets where the work runs, either an Anthropic-managed cloud sandbox or a self-hosted sandbox.

A session in Claude Managed Agents (beta) is a running agent instance within an environment. It performs a specific task and generates outputs. For example, "analyze these log files and write a summary" could be one session's task. After launch, your application communicates with the session through events, beginning with a user message.